**One large skill or several small ones?**

Claude can draw on multiple skills in a single conversation, so there is no need to merge unrelated workflows into one. A team with both a report format and a review checklist would do better writing two custom skills, since smaller skills with a narrow purpose work together better than one sprawling skill does. Among the best practices for writing custom skills for Claude, this one is called keeping the skill focused.